HTTP 429 from the Claude API does not always mean that traffic is too fast. The same status is returned once an organization reaches the monthly spend cap of its usage tier. This version differs from a per-minute rate limit in two ways: the response has no `retry-after` header, and retries go on failing until access resumes. It is the exception to the rule that a 429 (`rate_limit_error`) is retryable.